Hard spend caps in Claude Enterprise place ceilings on usage. An admin can set one for the full organization, for individual users, or for a group, and in the group case each member gets the limit. Caps bind right away. Anthropic advises setting them once the organization's usage baseline is known.